**Fallbacks on refusal in Java, server-side and client-side**

When an API provider lacks server-side fallbacks, a Java application can rely on client-side fallbacks middleware instead. That middleware arrived on 2026-06-09, the same day as support for server-side fallbacks on refusal and for the models claude-fable-5 and claude-mythos-5. The Anthropic Java SDK release responsible was 2.39.0.